**Does it really matter which Sentry permissions I approve for the scheduled triage agent? It only writes a report.**

It matters, because the agent can do anything the grant and its enabled tools allow. The production notes for the Sentry triage Managed Agents quickstart (`managed-agents/sentry` in the GitHub repository anthropics/claude-quickstarts) advise keeping the Sentry OAuth grant read-only, which means approving only **Inspect Issues & Events** and **Seer** on Sentry's consent screen. Their reasoning concerns prompt injection, meaning instructions planted in text the agent reads, such as an issue title. With a read-only grant, such an injection can at worst read what the on-call engineer could. If **Triage Issues** were approved, the same injection could resolve or reassign issues.